A developer at a travel-booking startup has been testing ways to make a Claude API itinerary planner respond sooner. His spreadsheet holds timings from every stage, and he is about to copy the best figures into a summary for the product lead.

Those are not the figures that a measured latency search reports. The search, which compares many speed changes on an eval (a scored task set), chooses two results: the best at no more than today's cost and the best within the cost limit per task. Its last stage re-runs both in a fresh pass.

A pass runs setups over the same tasks, interleaved, with the current setup always included. The numbers from this fresh pass are the ones that go in the summary. The re-run is held back when the plan is priced. With those numbers in hand, the product lead decides.